**Unit tests: how many sends per custom tool call?**

*I'm mocking `client.beta.sessions.events.send` in tests for our Claude Managed Agents Python client. I planned to assert exactly one outgoing event per custom tool call. Safe assumption?*

That assertion is wrong for two of the four outcomes. The count depends on `evaluated_permission` on the `agent.custom_tool_use` event and, for `"ask"`, on the decision that your side makes.

- `"allow"`: one event, `user.custom_tool_result`.
- `"ask"`, approved: two events, `user.tool_confirmation` first and `user.custom_tool_result` second.
- `"ask"`, rejected: one event, `user.tool_confirmation` with `"result": "deny"`.
- Evaluated as deny: zero events, since the server answers that call itself.

Write one test per line of that list. The two single-event outcomes send different event types, so assert on `type` as well as on the count.